**Some entries I pulled from the MCP Registry have status `"deleted"`. I figured that just means the author retired the project, so I've left them listed in my marketplace. Fine?**

That reading is probably wrong. In the MCP Registry, a `"deleted"` status typically indicates that the server violated the registry's moderation policy. That policy is permissive, so a violation suggests the server might be spam, malware, or illegal.

Aggregators, which are downstream consumers of the registry such as your marketplace, may prefer to remove these servers from their index. Removal is your choice rather than a requirement. Either way, keeping your copy of each server's `status` field current is recommended, because it can change after you first store the server. The MCP Registry is currently in preview.